**Editing a Workspace with AWS credentials**

On Claude Platform on AWS, a Workspace can be changed with AWS credentials and SigV4 signing. In this curl example, the access key ID and secret go to `--user`, the session token goes in `x-amz-security-token`, and the signing option names the Region and `aws-external-anthropic`. The `anthropic-workspace-id` header carries `$ANTHROPIC_AWS_WORKSPACE_ID`, while the URL ends in `$WORKSPACE_ID`.

```bash
curl https://aws-external-anthropic.$AWS_REGION.api.aws/v1/organizations/workspaces/$WORKSPACE_ID \
    --aws-sigv4 "aws:amz:$AWS_REGION:aws-external-anthropic" \
    --user "$AWS_ACCESS_KEY_ID:$AWS_SECRET_ACCESS_KEY" \
    -H "x-amz-security-token: $AWS_SESSION_TOKEN" \
    -H "anthropic-workspace-id: $ANTHROPIC_AWS_WORKSPACE_ID" \
    -H 'anthropic-version: 2026-10-21' \
    -H 'Content-Type: application/json' \
    -d '{"tags": {"env": "prod", "team": "platform"}}'
```

The operation being called is the beta Update Workspace endpoint.